**Auto mode in Claude Tag**

Auto mode is how Claude Tag sessions handle permissions. In this mode, Claude's permission checker reviews each action and can stop it. It replaces the permission prompts that a Claude Code user approves in the moment. For routine actions in sessions started from Slack, an admin grants approval ahead of time with auto mode allow rules.